# Worked example: a Claude Code cloud session on a GitHub Enterprise Server repository

A developer maintains `platform/api-service` on the company's GitHub Enterprise Server (GHES), a self-managed GitHub instance at `github.example.com`. The company is on one of the two plan types with GHES support, Team or Enterprise, and an Owner has already connected the instance to Claude Code.

She starts with a local clone:

```bash
git clone git@github.example.com:platform/api-service.git
cd api-service
```

From that directory she hands the task to a cloud session:

```bash
claude --cloud "Add retry logic to the payment webhook handler"
```

The command names no host. Claude Code detects the GHES hostname from the git remote of the working directory and sends the session through the instance that the organization configured. The session makes its own clone from GHES and pushes its changes to a branch, while she watches progress at claude.ai/code.

To continue the work locally, she pulls the session into her terminal:

```bash
claude --teleport
```

Before loading the session history, teleport checks that she is in a checkout of the same GHES repository, which the `api-service` directory is.

Her team also keeps a plugin marketplace, a repository of internal tooling, on the same GHES host, and she considers installing from it inside the cloud session. That route is unreliable. A cloud session clones marketplaces inside its sandbox, which can reach a GHES instance only when the session's repository lives on that instance. That condition holds for her, but the sandbox's git credentials are scoped to the session's repositories, so a same-instance install can still fail. The alternatives are the CLI, managed settings and claude.ai.